Card spend that has not yet reached the books is, according to Anthropic's cash-flow-snapshot skill, the most common reason a cash forecast turns out quietly optimistic. The small-business plugin's skill also needs a starting cash figure, preferably sourced from an account rather than recalled by the owner. Ramp addresses both: it provides the unbooked card spend, and, on the condition that the owner banks with Ramp, its business and treasury account balances serve as the sourced opening balance.